To tell whether an admin of the organization approved or dismissed a member's request, check the `admin_request_resolved` activity from the Claude Compliance API endpoint `GET /v1/compliance/activities` for the value `"decision"`. The other possibilities are `"unspecified"` and null. A client should also expect two further cases: older records lack the field entirely because they were stored before it existed, and new values may appear later. The optional field in question is `resolution`.

```json
{
  "type": "admin_request_resolved",
  "resolution": "decision"
}
```